To catch `rm -rf` in a Bash tool command with Anthropic's hookify plugin, a rule needs only one condition, expressed as the Python-syntax regex `rm\s+-rf` alongside `event: bash`. Under a bash event the regex is matched against the command; under a file event the same kind of regex is matched against `new_text`. In simple single-condition hookify rules, this regex is placed in the frontmatter field called `pattern`.

```yaml
event: bash
pattern: rm\s+-rf
```